It's day four after a safety item landed in a shipping line's own storage bucket, and the one person who can answer it is at sea for another week. The shipping line uses a port-scheduling assistant built on Claude, and nobody is sure whether waiting is fine.

The item is a Safety Case from Enterprise Frontier Safeguards (EFS) on Claude Platform, and it has a 7-day response period. A customer that holds its own bucket and needs more time must tell the company that provides the product before those 7 days end. Here, the shipping line should contact the scheduling vendor now, not when the employee returns.

The vendor can't write the answer, because the customer responds with its own response file. Since Anthropic doesn't notify the customer of a Safety Case, the vendor should explain the 7-day period and file alerts during setup.